**After editing `autoMode.environment` or `autoMode.allow`**

`autoMode.environment` lists destinations you trust and `autoMode.allow` describes routine actions you permit; both give context to the classifier that reviews tool calls in Claude Code auto mode. Once you add an entry to either one to fix a denial, there is one more step: ask Claude to retry. The retry sends the call through the classifier again, so it gets checked a second time.